**Incident review: four executor defects in one link-checking run**

*Setting.* An illustrative link-checking agent uses `claude-sonnet-5-5` with the browser use tool (`browser_toolset_20260801`) through the Messages API. Anthropic runs none of the browser actions. The team's executor, its own browser automation code, handles every call, and the API doesn't enforce the bounds and output conventions that it states to Claude.

*Defect 1: text came from the wrong tab.* The executor discarded `tab_id`. Every navigation, capture, pointer, keyboard, timing, page-reading, form, file, diagnostics, and scripting member accepts this optional input. The fix uses the named tab when `tab_id` is present and the active tab otherwise.

*Defect 2: going back failed.* The `navigate` handler put `https://` in front of `"back"`. It now recognizes the history keywords `"back"`, `"forward"`, and `"reload"` first, then reads a scheme-less URL as `https://`, parses it with a URL parser, and returns an error result for any scheme other than `http` or `https`. Its short acknowledgment now also carries a `browser_state` block whenever the tab's URL or title changed.

*Defect 3: a five-minute stall.* A `wait` call with a `duration` of 300 was executed as written. The allowed range is 0 to 30 seconds, identical to that of `hold_key`, so both handlers share one Python check:

```python
def duration_in_range(duration):
    return 0 <= duration <= 30
```

*Defect 4: an oversized page read.* The `read_page` handler returned a sitemap's whole accessibility tree. Output now stops at 50,000 characters, and the returned text says that it was capped, which lets `claude-sonnet-5-5` narrow the next read with a smaller `depth` or a `ref`.